`summary.json` carries structured details about one variant (one version of the Claude app under test) for the claude-api skill's eval report builder. It sits in the variant directory and is optional. Its four keys have this shape:

```text
{"description", "label", "target": "system_prompt"|"skill"|"tools"|"code", "suspicious"}
```

The `target` key takes one of the four strings listed. A variant with no `summary.json` is still handled: the builder falls back to the first line of `change.md`, the file that records what changed and why.